**Q: What arguments does the model pass to Claude's advisor tool? I figured it would need to write a question or summarize the task for the second model.**

It passes none. A call to the advisor tool (beta, type `advisor_20260301` in the Claude Messages API) has no parameters. When the executor, the faster model working on your request, calls `advisor()`, its conversation history is forwarded automatically to the stronger advisor model. That history covers the task, each tool call made so far and each result that came back, so no summary has to be written.

Configuration such as which advisor model to use belongs on the tool definition. In Python:

```python
{"type": "advisor_20260301", "name": "advisor", "model": "claude-opus-5-6"}
```